The Claude for Legal gallery of artifacts ties results to where they came from: each answer or output links to its source. Anthropic states this in the changelog entry that announced the gallery. The artifacts are interactive tools for specific legal tasks, such as trackers and dashboards, and their names include Cite check, Jurisdiction survey matrix and Tabular review.